Having decided that her apartment-hunting assistant shouldn't run page scripts, a developer switches that ability off and deletes its handler. A reviewer asks what the dispatcher would do if a call with that name arrived anyway.

Her Claude Messages API request declares the browser use client toolset, a single entry of Anthropic-defined member tools that her application runs, with one member disabled:

```json
{
  "type": "browser_toolset_20260801",
  "configs": {
    "javascript_exec": { "enabled": false }
  }
}
```

A disabled member is removed from the tools Claude receives. The dispatcher still needs a branch for it: if Claude names the disabled member, her application should return an error `tool_result`. The same handling applies to members disabled in `computer_toolset_20260801`. She also can't disable every member this way, since such a `configs` is rejected and the entry should be omitted instead.